`NewStreaming` on `client.Messages` accepts two arguments in the Claude API Go SDK, a context such as `context.Background()` and an `anthropic.MessageNewParams`. Its result is a single value, the stream, so the assignment is written `stream := ...` with no `err` beside it. Errors are read from `stream.Err()` after iteration.

```go
stream := client.Messages.NewStreaming(context.Background(), params)
defer stream.Close()
for stream.Next() {
    _ = stream.Current() // handle the event here
}
if err := stream.Err(); err != nil {
    log.Fatal(err)
}
```